A comic-book studio drafts villain monologues with Claude from a Python worker. Some drafts come back declined, and the programmer wants a second model to take over without writing a loop.

In the Python SDK this is `BetaRefusalFallbackMiddleware`, the client-side refusal fallback middleware, currently in beta. It is registered on the client with a fallback list, the ordered entries to try. Its state object comes from `BetaFallbackState()` and is passed by wrapping the call in a `with` block:

```python
state = BetaFallbackState()
with state:
    ...  # beta-namespace Create a Message call
```

The worker still needs exception handling around the call. When a non-streaming retry returns an error, the Python SDK raises that error. It doesn't continue to the next entry or hand back the earlier refusal.